**Decision guide: will Anthropic SDK middleware cover my API and platform?**

SDK middleware intercepts the requests that your Anthropic SDK client sends and the responses it receives. Its status depends on which API you call and where you call it.

**If you call the Messages API,** the platform does not restrict you. Middleware is available with all models on each of these:

- Claude API
- Claude Platform on AWS
- Claude Models on Google Cloud (Anthropic managed)
- Claude Models on Google Cloud (Google managed)
- Amazon Bedrock
- Amazon Bedrock (bedrock-runtime)
- Microsoft Foundry

**If you call the Managed Agents API,** look at the platform first. Support is in beta, for all models, on three platforms: the Claude API, Claude Platform on AWS, and Claude Models on Google Cloud (Anthropic managed). The other four, which are Amazon Bedrock, Amazon Bedrock (bedrock-runtime), Claude Models on Google Cloud (Google managed), and Microsoft Foundry, list middleware support for the Messages API alone. The two Google Cloud offerings differ here, so confirm which one you use.

**If you want to observe an agent's own model calls,** middleware is the wrong tool. With Managed Agents it runs on the calls that your SDK client makes to the Managed Agents API. The model calls that the agent makes inside its loop are invisible to it.

**If you want declined requests retried on another model,** consider the built-in refusal-fallback middleware. When Claude declines a request sent through `client.beta.messages` (the Python spelling) with `stop_reason: "refusal"`, it resends the request to a fallback model automatically. You have to register it, because it is off until you do.